**Q: What do I actually write down when the bio-research plugin tells me to map my project's decision tree?**

Mapping is Phase 1 of the Decision Tree Navigation skill in Anthropic's bio-research plugin, and it asks you to identify four things about your project, each paired with a question:

1. **Initial plan:** What was the intended path?
2. **Branch points:** Where might alternative paths emerge?
3. **Decision criteria:** What determines which branch to take?
4. **New information:** What could change the landscape?

Together these describe the route you meant to take, the places it could fork, how you would choose at each fork, and what might alter those choices.